**The driver-side endpoint for remote test runners**

The driver-side endpoint receives the replies that a capture Stop hook POSTs from remote test runners in a Claude Code self-hosted environment, a feature in public beta on Team and Enterprise plans. It can be anything that accepts the POST and holds the reply until the test asks for it. A small HTTP listener inside the CI job works, and so does a webhook receiver you already run. Since the hook runs on your infrastructure, the endpoint only needs to be reachable from your runners.